# How to fix `403 linked_billing_required` on the Claude API

Linked billing is a beta feature in which a customer connects their Claude organization to a user profile in your OAuth app and pays for the requests you bill to it. Anthropic limits some organizations to billing customers only. If yours is one, a request that isn't billed to a customer returns `403 linked_billing_required`. Resending it with `bill_to: "self"`, the usual way to serve a refused customer at your own cost, isn't available to you.

## Step 1: Bill a customer

Either authenticate with the customer's access token or set the billing policy:

```json
{
  "billing_policy": {
    "bill_to": "user_profile"
  }
}
```

A request that sends `billing_policy` needs the beta header value `user-profiles-billing-2026-10-01`. With `bill_to: "user_profile"`, also put the profile ID in the `anthropic-user-profile-id` header, unless you use the customer's access token.

## Step 2: Check whose organization the profile is linked to

A profile linked to the organization that owns your app works only while the app's status is **Testing**. Outside that status, bill a customer's profile.

## Step 3: Check `access_type`

The profile's `access_type` must be `passthrough`. Update the profile with `"access_type": "passthrough"` and allow about 10 minutes for the change to take effect.

## If the code changes after your fix

Seeing `403 user_profile_not_billable` next points first to the credential. A request that bills a customer must authenticate as the app's operator service account or with a customer's access token. An API key with no service account behind it fails, and so does a former operator account that no longer operates any OAuth app. Change the credential on the request, because relinking won't clear that cause.